A library-catalog cleanup agent, built with Claude Managed Agents on the Claude API, lives in a workspace shared with several other projects. Its developer has been messaging the workspace owner before each run to ask whether the processing location was changed.

The messages are needed only because the agent has no pin. An unpinned agent takes the workspace's default inference geo, the setting for where model inference runs, and follows it on each request. To fix the location on the agent itself, the developer puts `inference_geo` in the agent's model configuration:

```
"inference_geo": "us"
```

The other accepted value is `"global"`. Once pinned, that geography serves model requests for sessions running the agent, unless a session overrides it at creation. A `"us"` pin prices those model requests at 1.1x the standard rate.